A client calls a clinic student asking whether she should accept her landlord's offer. The student is already preparing a short note about a filing and considers adding a paragraph with his recommendation.

That paragraph falls outside the client-letter skill in the legal-clinic plugin of Anthropic's claude-for-legal repository. The skill handles routine correspondence from templates, such as appointment confirmations, document requests and brief updates, and does not give substantive advice. It offers a simple test: if the letter would say "here's what I think about your case" or "here's what you should do," it isn't routine.

The skill names two routes for such content: `/status client`, or a conversation with the professor first. The student keeps the filing note to its one-line update and takes the question about the offer to his professor.